Carlos's startup isn't in Claude's Connectors Directory yet, but he wants to see its map editor running inside Claude.

He can test the MCP App through a custom connector, a server added to Claude by URL. Embedded sites for custom connectors are available only to a limited set of organizations, and not in every conversation.

1. Declare the editor's origin in `_meta.ui.csp.frameDomains`.
2. Allow `https://claude.ai` and the sandbox host, which serves the app's view, in the site's `frame-ancestors`. Compute that host for the test address, since it derives from the server URL.
3. Add the server as a custom connector.
4. In Claude on the web, start a conversation with the unified Claude experience, which combines chat and Cowork.
5. Ask Claude to open the view, naming the connector.
6. Allow the origins that Claude lists.
7. Confirm that the editor renders.